**We've agreed Claude is a good fit for summarizing our legal documents. Can I go straight to writing the pipeline?**

Two pieces of preparation come first. Start by determining which details the summaries should extract. Any given document can be summarized correctly in many ways, and Claude finds it difficult to choose what to include unless you give it direction. For a sublease agreement, the list might cover the parties, the property, the term and rent, and similar items.

Then establish success criteria, so you have a way to judge the summaries Claude returns. Summary quality often has no clear-cut, objective metric, so pick the criteria you will use. Candidates include factual correctness, legal precision, conciseness, consistency, readability, and bias and fairness.